**Q: I've written plenty of initiation reports, and every shop handles competitors differently. What does Anthropic's initiating-coverage template expect?**

Three elements make up the Competitive Landscape part of the initiating-coverage skill's report template in anthropics/financial-services. The first is a competitive positioning matrix, a 2x2 chart that places the company and its competitors on key dimensions. The second is a table that sets the company beside four competitors, labeled Comp A through Comp D, on revenue in billions of dollars, growth %, market share, gross margin and key differentiator. The third is a narrative of 2-3 paragraphs analyzing competitive strengths and weaknesses, market positioning, share gains or losses, and competitive moats.